# Questions and Answers: Streaming and Batching Claude API Server Tools

Server tools, such as web search, web fetch and code execution, are run by the Claude API inside a server-side agentic loop. Each call appears in the response as a `server_tool_use` block.

**Do server tools need a separate stream?**
No. Their events are part of the ordinary server-sent events (SSE) flow. For a tool that Claude calls directly, the `server_tool_use` block opens with `content_block_start` and continues with `input_json_delta` events, just as a client `tool_use` block does.

**Does the result arrive in pieces too?**
It does not. A single `content_block_start` event holds the whole result block, and no deltas follow.

**Which server tools work in batch processing?**
All of them do. Typical jobs are running analysis code across many files, comparing a large collection of documents with current sources, and adding web information to a dataset.

**How does the loop differ in a batch?**
It behaves as in a synchronous request, but it is allowed more iterations per turn.

**What happens at the iteration limit?**
The response finishes with `stop_reason: "pause_turn"`. Submitting a follow-up request that carries the returned content continues the turn.

**Does anything change with Resumable Messages?**
Resumable Messages are in beta. If a batch request enabled them, its `pause_turn` result is picked up in a later batch, and the continuation includes the resumption token as well as the paused content.